**ClaudeForFoundationModels: status and requirements**

The Swift package `ClaudeForFoundationModels`, which connects Claude to Apple's Foundation Models framework, is in beta. It targets the server-side language model API that the framework introduced in the OS 27 betas, and its APIs may change before general availability. It has three requirements:

- iOS 27, macOS 27, visionOS 27 or watchOS 27 (beta), the releases whose Foundation Models framework supports server-side language models.
- Xcode 27 (beta).
- A credential, either an App Attest client ID from the Anthropic console or an API key for simulator development.